**Q: I need to create Zoom meetings, react to their updates, and keep my OAuth token fresh. Does the Zoom plugin for Claude cover those together, or only as separate topics?**

It covers them together. The Zoom plugin, a partner-built Claude plugin in the anthropics/knowledge-work-plugins GitHub repository, ships a reference guide titled "Meeting + Webhooks + OAuth Refresh Orchestration". That guide implements a single solution for three jobs at once: creating a meeting, processing the webhook updates Zoom sends, and refreshing OAuth tokens safely. The file is `partner-built/zoom-plugin/skills/general/references/meeting-webhooks-oauth-refresh-orchestration.md`. It contains TypeScript patterns for a token broker, a meeting-creation call and a webhook receiver, designed to work as parts of one system.